**Q: Reconciling a streamed Claude API request, I think the same words were counted under two models. Bug in server-side fallback?**

That's the expected accounting. Server-side fallback (beta) retries a refused request on another model, and in a stream the first model may have written text before it declined. That text is counted in two places: in the first model's output tokens, and again in the fallback model's input tokens.

You can see both sides in `usage.iterations`, which holds one entry per attempt. The text contributes to `output_tokens` on the first model's entry and to `input_tokens` on the fallback model's entry. Each attempt is billed at the prices of the model that ran it, and an attempt that declined partway through its output is billed.